`resources/read` is the Model Context Protocol (MCP) request that retrieves the contents of a resource, which is data a server shares as context for language models. The client puts the resource's `uri` in `params`. In the 2026-07-28 specification the operation supports caching.

```json
{
  "jsonrpc": "2.0",
  "id": 2,
  "method": "resources/read",
  "params": {
    "uri": "file:///project/src/main.rs"
  }
}
```

For brevity the example omits `_meta`, whose required fields every request MUST include.